Java SDK support on Claude Platform has a defined scope. The SDK can call the Claude API, and it offers tool use with annotated classes, a way of working with tools that is in beta. One thing falls outside that scope: the Agent SDK is not yet available for Java. A Java developer therefore has the API and the beta annotated-class tool use to build on, with no Java Agent SDK alongside them.